**Flashcards: identifiers to remember for Claude structured outputs**

Structured outputs constrain Claude's response to a JSON schema sent in the request. Cover the back of each card and answer from memory.

**Card 1.** *Front:* In the Anthropic Python SDK, `response = client.messages.parse(...)` was called with `output_format` set. Where is the structured result?
*Back:* On the returned object's `parsed_output` attribute, read as `response.parsed_output`.

**Card 2.** *Front:* Which Haiku IDs support the feature?
*Back:* `claude-haiku-5-5` and `claude-haiku-4-5-20251001`.

**Card 3.** *Front:* List the four supported Sonnet IDs.
*Back:* `claude-sonnet-5-6`, `claude-sonnet-5-5`, `claude-sonnet-5` and `claude-sonnet-4-6`.

**Card 4.** *Front:* Fable and Mythos share three supported version suffixes. What are they, and what IDs result?
*Back:* 5, 5-1 and 5-2, giving `claude-fable-5`, `claude-fable-5-1`, `claude-fable-5-2`, `claude-mythos-5`, `claude-mythos-5-1` and `claude-mythos-5-2`.

**Card 5.** *Front:* One further Mythos ID has no version number. Name it.
*Back:* `claude-mythos-preview`, which also supports structured outputs.

**Card 6.** *Front:* What setting turns on strict tool use, and what does it have in common with structured outputs?
*Back:* `strict: true` on a tool. The two use the same grammar pipeline.

**Card 7.** *Front:* How is strict tool use treated under Zero Data Retention (ZDR)?
*Back:* With the same "qualified" eligibility as structured outputs. Only the JSON schema is cached, for up to 24 hours since it was last used. Prompts and Claude's outputs are not stored, and restrictions apply to Covered Models.